**My understanding is that I don't normally have to send `SEEN` feedback for every Glean result that comes back. Is that correct?**

Yes. On Glean's `/rest/api/v1/feedback` endpoint, which reports actions on search results so the ranker can learn, the `SEEN` event marks an impression only. The Glean API reference in the enterprise-search skill, from Anthropic's claude-tag-plugins repository, calls it usually unnecessary, because backends record impressions at search time. The events that carry a judgment are different ones: `UPVOTE`, `CLICK` or `VIEW` for a result that was read and relied on, and `DOWNVOTE` or `DISMISS` for one that was opened or considered and rejected.